A request for a skill's zip archive on the Claude API has to answer two questions: which skill, and which version of it. Both answers travel in the URL path as strings. The first goes in `skill_id` and the second in `version`, as in this path for the beta Download Skill Version Content endpoint:

```
/v1/skills/{skill_id}/versions/{version}/content
```